**Transcript mode keys in Claude Code fullscreen rendering**

Transcript mode is the review view of fullscreen rendering, a research-preview display mode of the Claude Code CLI. `Ctrl+o` toggles between it and the normal prompt. Inside it, navigation works like the `less` pager:

| Key | Action |
| :- | :- |
| `j` / `k` or `↑` / `↓` | Scroll one line |
| `g` / `G` or `Home` / `End` | Top or bottom |
| `{` / `}` | Previous or next prompt |
| `Ctrl+u` / `Ctrl+d` | Half a page |
| `Ctrl+b` / `Ctrl+f` or `Space` / `b` | A full page |

Press `Ctrl+o`, `Esc`, or `q` to go back to the prompt.